# Welcome note to a new teammate: our three most common session calls

Hi, and welcome. Our release assistant runs on Claude Managed Agents (beta), and most of your early work will use three calls from the Python SDK. Below, `client` is the SDK client and `session` is an existing session.

The first call answers "what has happened so far?" It retrieves the session's full event history:

```python
events = client.beta.sessions.events.list(session.id)
for event in events.data:
    print(f"[{event.type}] {event.processed_at}")
```

Each printed line carries the event's type and its `processed_at` value.

The second is the same call with a filter. Give `types` a list of event type strings and only those types come back. We use this one to see which tools the agent called and what came back from them:

```python
events = client.beta.sessions.events.list(
    session.id,
    types=["agent.tool_use", "agent.tool_result"],
)
```

The filter changes its spelling outside Python. Our Go service writes `Types`, as C# code would. In curl it is `types[]`, and the CLI flag is the singular `--type`.

The third call changes the agent's guidance mid-session with a `system.message` event, which works only if the agent's primary model supports it:

```python
client.beta.sessions.events.send(
    session.id,
    events=[
        {
            "type": "system.message",
            "content": [
                {"type": "text", "text": "The release branch is frozen. Propose changes, but do not merge."},
            ],
        },
    ],
)
```

That example revises a constraint. The event also suits a change of persona, or context that we fetch at runtime, such as the user's current timezone.